**Q: One argument of my Claude Agent SDK custom tool has a sensible fallback, so Claude shouldn't have to supply it every time. Where does the default go?**

Split the work in two: declare the parameter optional in the input schema, and apply the default value in the handler, the function that runs when Claude calls the tool.

In TypeScript, add `.optional()` to the Zod field, as in `hours: z.number().optional()`, and fall back in the handler when it is missing.

In Python, the short dict schema such as `{"latitude": float}` requires every key. Switch to the JSON Schema form, leave the parameter out of `required`, and read it with `args.get()`, for example `args.get("hours", 12)`.